The `effort` parameter of the Claude API, which gives cost-quality control, has a default that depends on the model. It is `medium` on Claude Opus 5.6, Claude Sonnet 5.6 and Claude Opus 5.5. It is `high` on Claude Opus 5. In the Anthropic Go SDK the parameter appears as `Effort` under `OutputConfig`. On the three models that default to `medium`, thinking (Claude's internal reasoning) is always on, and `Effort` is how its depth is controlled.